Someone who has to answer a chargeback or dispute on Stripe has a deadline to meet. The Claude marketplace carries a plugin aimed at this situation, one whose listing describes its purpose as getting the response to a Stripe chargeback or dispute made before that deadline. The plugin is called ChargebackDesk, and the address of its marketplace page is claude.com/marketplace/plugins/chargebackdesk.